`Mcp-Param-Region` illustrates why Model Context Protocol (MCP) proposal SEP-2243 (created 2026-02-04, Final) introduced `x-mcp-header` for Streamable HTTP. The client detects the annotation `"x-mcp-header": "Region"` on a tool parameter and automatically adds `Mcp-Param-Region: us-west1`, so a load balancer can route on the header without parsing the body. Lacking it, a global load balancer must terminate TLS and parse the entire JSON body to find `"region": "us-west1"`. The SEP is a historical record, and the current MCP specification is authoritative.